**Q: My MCP server requires authentication. If a `basket_id` it issued gets pasted into a shared chat, can someone else use it?**

Not if your server checks authorization on each call. For authenticated Model Context Protocol servers, SEP-2567 (created 2026-03-11) recommends that a state handle, the server-minted ID that the model passes between tool calls, only identify the resource. The auth context on the request determines access. Google Doc IDs and GitHub PR numbers take the same posture: knowing the ID does not by itself grant anything.

In practice, a call such as `add_item(basket_id, ...)` should validate the pair `(handle, auth_context)` every time. Servers that do so are unaffected by handle exposure. This is guidance rather than a protocol requirement, so the check is yours to implement.